Holding an organization-scoped key does not by itself let software act in every workspace of an Anthropic organization, and neither does a federated token obtained through Workload Identity Federation. Outside the default workspace, the identity behind the credential must first be added as a workspace member. That identity is the service account (`svac_...`), an organization-level principal for Claude API workloads that always belongs to the default workspace.